With two tunnels in the organization and an irreversible action ahead, the domain identifies the right one. After the old install of a "This is a beta tunnel" MCP tunnel has been stopped in Claude Enterprise, the Owner opens the tunnel with the old domain, not its replacement. No connect or setup tokens exist on it to revoke in advance. The permanent action is in the tunnel's three-dot menu, labeled **Archive**.